To test audio specifically with the Zoom Probe SDK, an app passes three arguments, covering input constraints, output constraints and duration:

```js
diagnoseAudio(inputConstraints, outputConstraints, duration)
```

To test video, it passes constraints along with a renderer type and a target:

```js
diagnoseVideo(constraints, { rendererType, target })
```

The probe-sdk skill in Claude's partner-built Zoom plugin groups these two calls under the name targeted diagnostics, a step that comes before comprehensive diagnostics.